**Q: The change I need to my Claude connector directory listing isn't offered anywhere in the dashboard. Who do I contact?**

Email `mcp-review@anthropic.com`. That address handles listing edits that the developer portal at claude.ai/directory/manage doesn't offer, and it's also the route for escalations.

First check that the edit really isn't self-service. Listing metadata, company details, and the display name are editable on the submission detail page. Sign-in changes go through **Connection & authentication** on that page, and upload and download hosts are managed under **File hosts** on the **Settings** tab. The URL slug is a separate case: it's permanent once your remote MCP server is published.